**I never added our CI service account to any workspace that I remember, yet it can use my custom Claude Skills. How?**

Check whether those Skills were uploaded to the Default Workspace. On Claude Platform, every service account can use the Default Workspace in addition to any workspace you add it to. The same holds for every user whose organization role allows API access.

Custom Agent Skills (Skill bundles that you upload) are available across the workspace that holds them, so any API key with access can read, use and delete them. For Skills that must stay separate, do two things: keep them in a workspace of their own, and access them only with API keys scoped to that workspace.